The `speed` field determines how much fast mode work a migration from Claude Opus 4.8 to Claude Fable 5.2 involves. Fast mode is opt-in for Messages API requests on Claude Fable 5.2, so a request that never set `speed: "fast"` needs no change for this feature. A request that carries the setting can run in fast mode and be charged fast mode prices:

```json
{"model": "claude-fable-5-2", "speed": "fast"}
```

Remove `speed` from any request that shouldn't use fast mode. To use fast mode deliberately, check what to send on your platform.